**`CLAUDE_CODE_RETRY_WATCHDOG` and spend limits**

`CLAUDE_CODE_RETRY_WATCHDOG` is a Claude Code environment variable for unattended sessions such as CI jobs. Set to `1`, it keeps retrying `429` and `529` capacity errors past the `CLAUDE_CODE_MAX_RETRIES` count. It does not retry through spend limits. For a request outside fast mode, Claude Code stops retrying on a `429` for a usage-credit spend limit, and also on a `429` for a gateway spend cap that resets on a schedule. This spend limit exception requires Claude Code v2.1.239 or later.